**Who and what do we need lined up before leaving Claude Enterprise for Claude Desktop on our own cloud provider?**

For a migration to Claude Desktop on 3P (Claude Desktop on a third-party provider), arrange these roles and tools first:

- An Owner or Primary Owner of your Claude Enterprise organization. Only the Primary Owner can run an organization export, so an Owner alone can't do that job.
- An admin for the cloud account, project, or subscription that will run inference.
- A way to deliver settings to devices. That can be the Enterprise Admin Console, an MDM profile, or a bootstrap server.

Each device also needs the latest Claude Desktop release.